Detecting a refusal in Claude Managed Agents, a beta API, takes two checks, since neither field is reliable alone. A refused turn may report `"end_turn"` in `stop_reason.type`, and its `stop_details` may be `null`. Finding `"refusal"` in `stop_details.type` or in `stop_reason.type` is enough to treat the turn as refused. Those fields are read from the `session.status_idle` event, which appears in the session's stream as the turn ends and the session goes idle.